**Q:** Counting child threads to stay within the cap of 25 in a Claude Managed Agents multiagent session. Some list entries have an `agent` of type `advisor`. Include them?

**A:** Leave them out. Advisor threads are exempt from the 25-child-thread limit. Managed Agents (beta) spawns one such thread for each consultation, when the primary thread asks its advisor model for guidance mid-turn.

They do appear in the session's thread list, and two fields describe them. `parent_thread_id` is set to the primary thread, and `agent` names the advisor model you configured. With `claude-opus-5-6` as the advisor, `agent` reads:

```json
{"type": "advisor", "model": "claude-opus-5-6"}
```

Skip entries whose `agent` has that type when you tally threads against the limit.